An HTTP 400 alone does not say why adding a project tag value failed, because the Claude Admin API's Add Project Tag Value endpoint uses that status for `cmek_key_disabled`, `invalid_tag_value`, `tag_key_archived`, `tag_key_not_list` and `too_many_listed_tag_values`. It also has a 403 error, `sandbox_egress_restricted`, and like any method it may return the general HTTP errors. To tell the specific codes apart, a client of this beta for eligible Claude Enterprise organizations reads `error.details.error_code` in the response body.